**Q: Single agent loop kit: late changes to the skill loaders and scripts?**

The README of the single agent loop kit (GitHub repository anthropics/single-agent-loop-kit) lists four, all made after both real-model runs of its example and checked offline only. The skill loaders were changed to refuse two skills with one name, and to refuse a skill that links out of the folder. The scripts were changed to escape names from their input before printing them. And `compare.py`, the script that sets two eval runs side by side, was changed to stop on a grade that is not a number.